**Trigger phrases for `tres-request-skill-update`**

`tres-request-skill-update`, the feedback skill of the TRES Finance plugin for Claude Code, lists phrases in its description that should activate it. Among them are "submit feedback", "report a bug", "request a feature", "something is broken", "the MCP is returning wrong data" and "I love this skill". The description also sets a limit: the skill should not trigger for general questions about how a skill works.